Twelve months from sign-up is how long a research group keeps its discounted seat prices, and only groups that have passed verification receive them. A lab that budgets around the listed figures should allow for two further conditions: applicable tax is excluded from them, and they can change at Anthropic's discretion. These are the promotional pricing conditions of Anthropic's Claude Team plan for scientists.